An infrastructure lead wants agent sessions to draw from a warm pool of sandboxes, but her cluster serves Kubernetes Agent Sandbox at `v1alpha1` only. She asks what `cma-dispatcher`, which gives each CMA session its own sandbox pod, can do there.

Warm pools belong to the claim path (`-claim-mode sandbox_claim`), where the dispatcher creates a SandboxClaim naming `spec.warmPoolRef`. That path exists on `v1beta1` alone, so her cluster is left with the direct path (`-claim-mode direct`), which uses no warm pool.

On the direct path the dispatcher creates a running Sandbox from the template with `shutdownPolicy: Retain`. The `fetch` container, which collects the work item, reads a fresh nonce Secret that the Sandbox owns. The Sandbox carries the same `anthropic.com/session-id` and handoff annotations that a claim would, so the dispatcher's loop treats it as its own session handle.